About the share of a feedback report that AI completed, the figure given was 95%: "Claude gets it 95% of the way there, and then our team adds final refinements before sending the report to the product managers." Getting to that draft took two steps, picking a Project and uploading a PDF, and the structured report came back in seconds. The estimate belongs to Justin Dorfman of Sourcegraph, quoted in an Anthropic case study in which Claude 3.5 Sonnet is the only model version mentioned.